Tracing a scheduled attempt back to its origin in Claude Managed Agents (beta) takes a few fields. What set it off appears in `trigger_context`, for instance `{"type": "schedule", "scheduled_at": "2026-05-09T00:00:00Z"}`. The agent involved appears as `"agent": {"type": "agent", "id": "agent_01ghi789", "version": 3}`. The owning scheduled deployment is in `deployment_id`, and the record's creation time is in `created_at`. All of these belong to a deployment run, an object of type `deployment_run` with an ID like `drun_01abc124`.